**Planning note: what a shared dev machine needs for four Claude API demos**

We want the Java, PHP, Ruby and Rust Claude API quickstarts runnable on one machine. The table lists how each gets its Anthropic SDK and how it starts.

| Language | Add dependencies | Run |
|---|---|---|
| Java (Gradle) | build file `build.gradle.kts` | `gradle run` |
| Java (Maven) | build file `pom.xml` | `mvn compile exec:java -Dexec.mainClass=QuickStart` |
| PHP | `composer require "anthropic-ai/sdk" "guzzlehttp/guzzle:^7"` | `php quickstart.php` |
| Ruby | `bundle init`, then `bundle add anthropic` | `bundle exec ruby quickstart.rb` |
| Rust | `cargo add anthropic`, then `cargo add tokio --features macros,rt-multi-thread` | `cargo run` |

Java has a version floor. The JDK must be 25 or later, and either Gradle or Maven must be on the `PATH`. Anyone opening `QuickStart.java` will find imports and a `static void main()` that prints through `IO.println`, with no class wrapped around it, and that is the intended form.

PHP and Rust each bring a second package. For PHP it is Guzzle 7, installed alongside `anthropic-ai/sdk`, and the script begins with `require 'vendor/autoload.php';`. For Rust it is Tokio, the async runtime. The Rust project itself comes from `cargo new claude-quickstart && cd claude-quickstart`, and its code replaces the contents of `src/main.rs`.

Ruby is managed by Bundler from setup to launch. The only gem that the setup commands add is `anthropic`, and `quickstart.rb` loads it with `require "anthropic"` on its first line before calling `client.messages.create`.